**Which sort keys does `GET /v1/organizations/analytics/usage` take, and what happens if I send none?**

The usage endpoint of the Usage and Cost Analytics API (in beta) reports token counts by type, and `order_by` has five valid values there: `total_tokens`, `output_tokens`, `uncached_input_tokens`, `requests` and `time`. Omit the parameter and you get `total_tokens`.

The four metrics rank rows across the whole date range, largest first unless you send `order=asc`. The `time` value is for time series: combine it with `time_bucket_width` and rows arrive bucket by bucket, newest first by default. Over raw HTTP, send `anthropic-beta: analytics-usage-cost-2026-08-24` and an `anthropic-version` header on every request.